**How many tools does a single tool search hand back, and who controls that number?**

By default, a search with the Claude API's tool search tool returns no more than 5 matching tools. The number can be changed per search through `limit`, an optional integer that Claude includes in its own search input. Valid values run from 1 to 10,000. On Claude 4.5 and later models, a regex search asking for up to ten matches has this input:

```json
{ "pattern": "weather", "limit": 10 }
```

You will find that object in the `input` of the `server_tool_use` block, which records the search call. Treat `limit` as a ceiling on how many matches come back; when Claude leaves it out, the default of 5 applies.